`Refusing to write <path>: it is a symbolic link. Write to the link's target path instead` is the tool error that Claude Code shows when the destination of a write is a symbolic link, a path that points to another file. Claude Code declines that write. As the message says, the fix is to write to the path that the link targets.